**`subagentPromptCacheTtl` and a mod's cache entries**

`subagentPromptCacheTtl` is the Claude Code setting that lengthens how long a prompt cache entry from a mod's `$.model.complete` call survives. Set to `1h`, it gives a TTL (time to live) of one hour. Otherwise an entry lasts five minutes after its last use. The TTL comes from the user's Claude Code settings, so the mod can't choose it in the `$.model.complete` call itself.